Meeting notes that Claude pushed to a connector show up in an accounting firm's archive with the ending chopped off. The developer reused a size setting from the code that exports chats, and the notes are still short.

The two Compliance API endpoints name that setting differently. In a remote session transcript, each `[Text from file ...]` entry, which holds connector text that Claude passed through a file, is truncated to 10,000 bytes by default. Passing `tool_result_max_bytes=-1` returns more:

```bash
curl --fail-with-body -sS -G \
  "https://api.anthropic.com/v1/compliance/apps/sessions/remote/cse_01WpQrStUvXyZaBcDeFgHjK6/messages" \
  -H "x-api-key: $ANTHROPIC_COMPLIANCE_ACCESS_KEY" \
  -H "anthropic-version: 2026-10-21" \
  --data-urlencode "tool_result_max_bytes=-1"
```

For chat messages, the unit is characters: the default is 10,000 characters, and the parameter is `tool_result_max_chars`. The remote session endpoint is available only to Claude Enterprise organizations, and these entries occur only in some organizations.